**Q: I left Claude Code running in auto mode in my terminal and went for coffee. It had been waiting on a prompt about writing through a symlink, but when I got back it had moved on and later asked me again. Is that intended, and can I make it just wait?**

It's intended. Claude Code 2.1.361 (January 6, 2027) changed auto mode in the terminal: after 4 idle minutes at a symlink write's prompt, Claude does the rest of the work first and then asks again.

To turn that behavior off, set the environment variable `CLAUDE_CODE_DISABLE_AWAY_TIMEOUT=1`, for example when you launch Claude Code:

```bash
CLAUDE_CODE_DISABLE_AWAY_TIMEOUT=1 claude
```